Sometimes a Claude Code plugin works only if a second plugin from the same marketplace, the catalog that lists both, is enabled. The author can have Claude Code install and enable that second plugin whenever a user installs the first. Name it plainly, or use an object carrying a semver `version` range to limit which versions are accepted. Either form goes in the first plugin's `plugin.json`, inside the `dependencies` array.